The Financial Snapshot in the S&P Global plugin's Sales/BD (business development) tear sheet is one compact table of three rows at most: revenue, gross margin % and employees. Its columns show the prior fiscal year, the latest fiscal year and the year-over-year change. The table tells a rep how big the company is, whether it is growing and whether it is healthy. EBITDA, enterprise value (EV) multiples, the balance sheet and net income are excluded, and a rep who needs deeper financials can request the equity research version. For private companies, only revenue and employees may be present.